**First time doing OAuth with MCP. The auth server side of my Claude Platform MCP tunnel is finished. Is there anything to change on the MCP server itself?**

Yes, one metadata document. Your MCP server's `/.well-known/oauth-protected-resource` response should name the tunnel hostname as its authorization server, which points it at the tunnel issuer:

```json
{
  "resource": "https://mcp.<tunnel-domain>",
  "authorization_servers": ["https://auth.<tunnel-domain>"]
}
```

Both values use your tunnel's domain. `resource` is the `mcp` hostname, and `authorization_servers` is an array holding the `auth` hostname, the same URL that the authorization server publishes as its `issuer`. This step belongs to the setup that routes backend OAuth calls through the tunnel. MCP tunnels on Claude Platform are in research preview.